`context.sendEmail({ to, subject, body })` delivers the forward in `forward_bugs_to_engineering`, an example one-click action in the TypeScript email-agent demo of anthropics/claude-agent-sdk-demos. The method belongs to the handler's `ActionContext` and is awaited. The recipient is not a parameter of the action: the handler hardcodes `engineering@company.com`. The subject joins the bracketed priority, the words "Bug Report:", the affected feature and the original subject.

```typescript
const engineeringTeam = "engineering@company.com";

await context.sendEmail({
  to: engineeringTeam,
  subject: `[${priority}] Bug Report: ${affectedFeature} - ${email.subject}`,
  body: forwardBody
});
```